Two founders building a grant-application assistant have spent a week debating models instead of shipping. Their tool will gather background material, draft sections and revise them over long sessions, and neither knows which Claude model to try first.

Anthropic's default for an undecided developer is Claude Opus 5.6, with the Claude API ID `claude-opus-5-6`. It is the recommended starting point for most workloads, and it is designed for long-running agentic coding and knowledge work, which describes multi-step research and drafting well. The founders can send `claude-opus-5-6` as the model ID, build their evals (test sets that score output quality) around it, and change models only if the results call for it.

One check comes first for some teams: any organization that uses zero data retention should review the data retention requirements before choosing Claude Opus 5.6.